MCP Apps was designed in SEP-1865 (created 2025-11-21) to unify two earlier approaches to user interfaces over the Model Context Protocol into a single open standard. One was pioneered by the community project MCP-UI and the other by OpenAI's Apps SDK. The proposal credited the architecture of both projects with significantly informing the design of the MCP Apps specification.